`memorySyncIntervalMs`, the TypeScript form of the `EnvironmentWorker` sync interval, takes `10_000` to mean 10 seconds. Python's `memory_sync_interval` expresses that duration as `10`, and Go's `MemorySyncInterval` as `10 * time.Second`. In all three SDKs the option defines the shortest time between two memory store syncs while a self-hosted Claude Managed Agents session (beta) is running. Left unset, it is 15 seconds. The lowest value it can be given is 5 seconds.